The deployment pipeline for a fitness-coaching app registers a fresh alert address with Anthropic for every preview environment. When a preview is torn down, the script switches its registration off and moves on. The developer wonders how long this can continue.

These registrations are endpoints in organization webhooks (beta, Claude API), managed with the Admin API under `/v1/organizations/webhooks`. One organization can hold at most 32 of them. An endpoint whose `state` is `disabled` still takes up one of the 32, so switching off frees nothing. With 6 enabled and 26 disabled endpoints, the organization is already full.

The teardown step should delete endpoints that are no longer needed, which an Admin API key can do. To clear the backlog, the developer lists the endpoints and deletes the leftovers. A single endpoint can also receive several event types through `enabled_events`, which keeps the count down.